**Q: We set `ReviewExpiryDays` to 9999 on our Enterprise Frontier Safeguards S3 bucket, so summaries stick around that long too, don't they?**

They don't. In a customer-owned Amazon S3 bucket for Enterprise Frontier Safeguards (in beta), `ReviewExpiryDays` sets the number of days after which Safety Case files and your team's responses expire, but a summary expires after 28 days if that comes sooner. With your value of 9,999, summaries expire at 28 days.

Their earlier versions are short-lived as well. Once a summary is expired, replaced, or deleted, it stays as an earlier version for at most 3 days, while other files stay for another `ReviewExpiryDays` days. In Terraform the same setting is named `review_expiry_days`.